`/document` is the documentation generator among the example Claude Code slash commands in the plugin-dev plugin's command-development skill. It takes one argument, labeled by `argument-hint: [source-file]`, and tells Claude to write Markdown suitable for project documentation in four parts. The overview gives purpose, main functionality and dependencies. API documentation gives signatures, typed parameters and return values, and exceptions. Usage examples cover basic usage, common patterns and edge cases. Implementation notes cover algorithm complexity, performance considerations and known limitations.

```
> /document src/api/users.ts
```